# Review notes: a dynamic workflow that grades pull requests

In Claude Managed Agents (beta), an agent with dynamic workflows writes a workflow made of phases, and a workflow run carries it out with agents that each work in their own thread. These notes review one such workflow, which collects changed files, has two judge agents assess each, and writes a summary.

**Finding 1: a list that can be empty.** The judging phase depends on the list of files that the collection phase returns. Nothing covers the case where that list has no entries, and any phase built on such a list deserves this question.

**Finding 2: a loose verdict word.** The prompt written for the judges asks whether a file "passed" and never says what passing requires. Check how a workflow's prompts define terms such as "passed" or "confirmed".

**Finding 3: an unused value.** Each judge returns a confidence note, but no later phase uses or checks it. The summary reports the same thing whatever the note says.

**Finding 4: judges that can see each other's work.** All threads of a run share the session's container and files. The two judges are supposed to be independent, yet their prompts do not keep either one from reading the other's output files. The prompts need to do so.

**Recommended fix for rules that apply to all agents.** Write the rule in the system prompt of the agent that authors the workflow, and add "state this to every agent word for word". Verify the result by searching the next workflow for the rule's wording.